About $0.23 USD per session went to writing tokens that the prompt cache had already held, in one arm of Anthropic's triage-agent test on Claude Sonnet 5 (long sessions, 5-minute cache). Two events produced that charge. At request 12, 39,000 cached tokens were written a second time, and at request 17, another 60,000 were. The first event was a switch from low effort to the default effort, and the second was one tool added to the agent. Both are cache-breaking changes, and made mid-session they force cache re-writes.